**400 ending in ``but no `web_fetch` tool was provided``. I'm only returning results for my own tool. Why does it care?**

Claude called `web_fetch`, a server tool that Anthropic runs, in parallel with your client tool, and the Claude API deferred the fetch until your results arrive. Your resume request stopped defining the waiting tool. Send the same `tools` array again.

The user message must consist solely of `tool_result` blocks, one per `tool_use` block in the response:

```json
{
  "role": "user",
  "content": [
    {
      "type": "tool_result",
      "tool_use_id": "toolu_01PjgRJLbXrXEMZwDNYLnBqk",
      "content": "Linux demo-host 6.8.0-52-generic x86_64 GNU/Linux"
    }
  ]
}
```

Add no text: a block after the results ends the assistant turn with the fetch unresolved, which also fails with a 400.